The job-post-builder skill in Anthropic's Small Business plugin includes a field called "Existing JD or template" in its role intake, where JD means job description. To fill it, Claude asks the user whether a prior version sits in Google Drive, in M365, or on their Desktop. The question is part of Phase 1, which finishes before research or writing starts.